**New to all this. I have an API key and a workspace ID and just want to see the workspace's details in my terminal. What do I type?**

Set two environment variables first: `WORKSPACE_ID` for the ID of the Workspace and `ANTHROPIC_API_KEY` for your key. Then call the Claude API's Get Workspace endpoint with curl:

```bash
curl https://api.anthropic.com/v1/organizations/workspaces/$WORKSPACE_ID \
    -H 'anthropic-version: 2026-10-21' \
    -H "Authorization: Bearer $ANTHROPIC_API_KEY"
```

The key travels as a bearer token in the `Authorization` header, and the `anthropic-version` header, which is optional for this endpoint, is set to `2026-10-21`. A 200 response prints the `Workspace` object as JSON. This command targets `api.anthropic.com` directly; Claude Platform on AWS and Google Cloud (Anthropic managed) use different URLs and credentials.